# How to roll out a managed configuration change when SSH remote sessions are running

Claude Desktop's SSH remote sessions run the Claude Code engine on the host, and an engine that started before your change may not follow it. Work through these steps.

1. **See whether the change can end engines.** When Claude Desktop launches and reaches the host, it can end an older engine if you turned off telemetry, traces, or a category of content capture; changed the inference provider, its address, or `otlpEndpoint`; removed a host from `allowedEgressHosts`; or blocked more in `disabledBuiltinTools`. A running turn (Claude's work until it finishes responding) and its commands are cut short when that happens.

2. **Tell users how to resume.** Opening the session continues the work with the new settings.

3. **Treat folder changes as delayed.** After you edit `allowedWorkspaceFolders` or its read-only entries, sessions already running use the old list until Claude Desktop starts a new engine for them, connected or not. Engines on Linux and macOS hosts started by Claude Desktop 6.6395.0 or later can check paths themselves when the app doesn't answer. Reachable engines are told to stop doing so once the app has read your change, while engines not yet told, for example during a disconnect, go on using the old list.

4. **Treat scheduling changes as delayed too.** Setting `scheduledTasksEnabled` to `false` removes Claude Code's scheduling tools from engines that start afterward, so `/loop` can't schedule work there. Running engines keep the tools until Claude Desktop replaces them, and a background command that ends can still start a turn.

5. **End engines yourself when certainty matters.** The app *can* end an older engine in the cases in step 1, but ending it yourself is the way to be sure that it has stopped.